**Am I right that Balyasny's AI chief sees imagination, more than the technology, as the limit on what agents can do?**

Yes, that was his stated view. Charlie Flanagan, Chief AI Officer of Balyasny Asset Management (BAM), told Anthropic in an interview about Claude Fable 5, published September 17, 2026, that the limits are "really just our own imagination". His reasoning was that the tools, data and models had reached a point where they can do real work for hours on end. He put the responsibility on people: "it's up to us to continue to reimagine what is possible." Looking ahead from that date, Flanagan predicted an "incredibly exciting" next 12 months.